**New to this. What does Claude Code do if I pick a model that needs usage credits and I have none left? Also, can I upload a Word file as an artifact asset?**

As of Claude Code 2.1.323, you get an options menu. It appears when a model needs usage credits that are turned off or used up, and it offers three choices: stop, switch to usage credits, or upgrade.

On your second question, the same 2.1.323 release added `.docx` support to Artifact tool asset uploads. A file in `.docx` format can therefore be uploaded as an asset through the Artifact tool from that version on.